**Pausing, resuming or deleting a Claude Tag routine from admin settings**

To stop a routine that someone set up in a channel, an Owner of the Claude organization can find it in an organization-wide list and open the ⋮ menu on its row. That menu offers actions including Pause (or Resume), Delete and View details. When the list is long, the Scope filter helps locate the routine. The list is the Scheduled work tab of Claude Tag's Activity page, at `claude.ai/admin-settings/claude-tag/audit`.